**Q: A colleague used Claude heavily this morning, but analytics chat shows nothing for today. I thought it was live data. Is it broken?**

Probably not, because the data isn't real-time. Analytics chat, the Enterprise plan feature for asking Claude about your organization's usage, is refreshed daily and reads from tables that are typically updated within one to two days. This morning's activity normally wouldn't appear yet.

Check the date shown on the result, which reflects the most recent data available. A lag of one or two days is typical. If the data is more than two days behind, contact Support.